Maintainers of the Model Context Protocol (MCP) project who receive a vulnerability report coordinate both the fix and the advisory across every affected SDK, so that the advisories are released together. If the root cause lies in the specification, they raise the report with the specification maintainers. CVE identifiers for MCP vulnerabilities are assigned through GitHub's CNA (CVE Numbering Authority).